**Q: When the API sends back no response headers, Claude Code retries for three more minutes and stops waiting, right? Mine seemed to wait much longer.**

Three minutes was the earlier behavior. Claude Code 2.1.261 (September 4, 2026) changed the handling for the case where the API sends no response headers: the retry waits up to `API_TIMEOUT_MS` instead of another 3 minutes. By default `API_TIMEOUT_MS` is 10 minutes, which would account for the longer wait you noticed.

That release also improved the messages shown in this situation so that they say what to change. Read the message on screen when it happens, and remember that the length of the retry's wait follows your `API_TIMEOUT_MS` value.